**Method and path of Create Action URL**

Create Action URL, part of the Claude API's beta user profiles API, uses the HTTP method `POST` on this path:

```
POST /v1/user_profiles/{user_profile_id}/action_urls
```

The `{user_profile_id}` segment is replaced with the ID of the user profile that the action is for. Calling the endpoint creates a link that takes the profile's end customer to the Verification Portal.